The build breaks on a podcast platform's show-notes generator. The developer submitted a group of transcripts to Claude as one job, waited for it to finish, and then guessed that the method for fetching the output was called `Results`. In the Anthropic C# SDK, the Message Batches API has no method of that name. Batch results come from `client.Messages.Batches.ResultsStreaming`, which takes the batch's ID.

```csharp
// client is an AnthropicClient; batch.ProcessingStatus is "ended"
await foreach (var item in client.Messages.Batches.ResultsStreaming(batch.ID))
{
    Console.WriteLine(item.CustomID);
}
```

The fix is to call `ResultsStreaming(batch.ID)` and walk through what it returns with `await foreach`. Each item stands for one request in the batch, here one transcript, and carries the `CustomID` label of that request.